Auto mode in local Code sessions of Claude Desktop changed in v5.11492.0 (2026-11-12). A session that Claude had started could itself start further sessions for its task with no approval from the user, as long as Auto's check allowed it. Two limits applied: 10 such sessions for each message the user types, and 5 at once.